SDK auto-pagination over sessions in Claude's beta Sessions API follows the `next_page` cursor automatically, and each language spells it differently:

| Language | Code |
| --- | --- |
| TypeScript | `for await (const session of client.beta.sessions.list())` |
| Java | `client.beta().sessions().list().autoPager()` |
| C# | `(await client.Beta.Sessions.List()).Paginate()` |
| PHP | `$client->beta->sessions->list()->pagingEachItem()` |
| Ruby | `client.beta.sessions.list.auto_paging_each` |

Every form in the table walks through all sessions and moves forward only. None of them steps back to an earlier page, which takes passing `prev_page` as `page` by hand.